A paralegal has been asked to turn a dense regulation into something that different teams can each pick up their share of. The text runs in long paragraphs, and she needs a sortable list.

The extraction step of the reg-gap-analysis skill, in the privacy-legal plugin of Anthropic's claude-for-legal repository, produces that list. Claude records every substantive requirement as a discrete, numbered item with its citation and a category. The skill defines six categories:

- Notice: what users must be told, the content of the privacy policy.
- Rights: what users can ask for, adjacent to data subject access requests (DSARs).
- Security: technical and organizational measures.
- Vendor: what must flow down to processors.
- Consent: opt-in and opt-out mechanics.
- Governance: the DPO (data protection officer), impact assessments and record-keeping.

Each numbered item then gets compared with current practice.